Custom tools on Claude Platform are tools that you define by giving a name, a description and an input schema. Claude asks to call a custom tool, while your code is what runs it and returns the result. A related feature, parallel tool use, means that Claude can call several tools in one response.